**If I fetch a transcript from Claude's Compliance API, do I only see the back-and-forth text, or also what the agent did with tools?**

Tool activity is part of it. In the Compliance API, which offers session endpoints to Claude Enterprise organizations, a transcript is the sequence of user prompts, assistant responses, and tool calls and results in one conversation. The unit that owns the transcript is the session, meaning a single conversation with Claude in an app or agent such as Cowork or Claude Code. A user who holds three separate conversations therefore produces three sessions, each with its own transcript. Long tool content is shortened: each tool input and each text entry of a tool result is truncated to 10,000 bytes by default, with up to about 1 MiB available on request.